**Q: Claude Tag remembered something wrong about our project, and there's a recurring job I want changed. Which settings page has memory and routines?**

You don't need a settings page for that. In Claude Tag, channel memory and routines are changed by talking to Claude in the channel, so tell it there what to correct or how the routine should change.

For oversight, Owners can review both on the Activity page, which has a Scheduled work tab and a Memory tab. Only an Owner can edit or delete memory entries. If you want a specific entry removed and you aren't an Owner, ask one to do it.